**Lab exercise: watching statelessness from a terminal with the `ant` CLI**

This exercise uses the `ant` command-line tool and Claude Sonnet 5.6 to show what the Claude Messages API needs for a second turn.

**Step 1.** Send one message with flags.

```bash
ant messages create \
  --model claude-sonnet-5-6 \
  --max-tokens 1024 \
  --message '{"role": "user", "content": "My cat is named Pixel."}'
```

In the response, find `id`, `type` (`"message"`), `role` (`"assistant"`), `model`, `stop_sequence` and the `content` array with its text block. Check whether `stop_reason` is `end_turn` or `max_tokens`; the second value means that the token limit ended the reply. Write down `input_tokens` and `output_tokens` from `usage`.

**Step 2.** Send only the question "What is my cat called?" The Messages API is stateless by default, so this request contains nothing about the cat.

**Step 3.** Send the whole history. You can repeat `--message` once per message, or pass the request body as YAML on standard input:

```bash
ant messages create <<'YAML'
model: claude-sonnet-5-6
max_tokens: 1024
messages:
  - role: user
    content: My cat is named Pixel.
  - role: assistant
    content: That is a good name.
  - role: user
    content: What is my cat called?
YAML
```

**Discussion.** The `assistant` line above is hand-written, which the API allows. Because a `user` message follows it, it isn't a prefill. That term covers only a developer-written `assistant` message in the last position, which the model continues, and Claude Sonnet 5.6 returns a 400 error for one.

An application that continues a real conversation doesn't paraphrase the reply. It appends an `assistant` message with the response's `content` array unchanged, and then the next `user` message. During tool use, the `thinking` and `tool_use` blocks in that array must go back as they came.